Resending is the right reaction when a Claude Tag API read of inherited values returns `503`, since that status means the API couldn't read a level such as the channel's workspace. A `400` points at the request itself: either a value that isn't a boolean was passed, or inherited values were requested on a setup or an update, which always respond with stored values. Both errors trace back to the `include_inherited` query parameter, and the `503` case arises when it is `true`. This beta API is available only to Claude Enterprise organizations.